`/run/agent-proxy-secrets/<id>` is the path where a root script writes each secret value for Claude Code's self-hosted Agent Proxy, when the values come from a secret manager other than AWS Secrets Manager or Google Cloud Secret Manager. Each file has mode 600 and belongs to the proxy's account. The directory has mode 755 and belongs to `root:root`. The script first writes the value to a temporary file in that same directory, created under `umask 077`, and then moves the file into place. It must never log the values.